**Case study: a product team with three requests**

A team that supports a hardware catalog brings its developer three requests, all to be built on Claude Managed Agents (beta). The platform runs an agent in a session, a running instance that performs a task and streams events back to the application.

The first request comes from support staff, who ask similar questions about the same product manuals every week. The developer picks the knowledge wiki quickstart, `managed-agents/knowledge-wiki` in the `anthropics/claude-quickstarts` repository. Its pattern has two phases: the document corpus is distilled once into a knowledge wiki, and the recurring questions are then served from that wiki for a fraction of the cost.

The second comes from product managers, who want to research competitors in a chat and see what the agent is doing. `managed-agents/chat-sdk` in the same repository is the closest match. It is a research analyst in a browser chat, built with Vercel's Chat SDK. One persistent session backs each conversation, the reply streams in, and a live feed lists the tool calls alongside it. The managers mention that they may prefer Teams later. That move needs a different Chat SDK adapter, and the same handler comes along. Slack, Discord and WhatsApp are reachable by the same swap.

The third request is a report every Monday morning that nobody has to ask for. The developer assigns it to a scheduled deployment, the Managed Agents feature that runs an agent on a recurring cron schedule.